Noor inherited a colleague's folder of test results for an Agent Skill and wants three things from it: the chart the agent drew, what the run cost in tokens, and an overall summary. She has been opening files at random.

An Agent Skills eval workspace, the directory of test results kept beside the skill, has a regular layout. Each `with_skill/` and `without_skill/` directory holds `outputs/` for files produced by the run, `timing.json` for tokens and duration, and `grading.json` for the results of assertions, the pass/fail checks. Aggregated statistics live in `benchmark.json`, which sits at the `iteration-N/` level, the directory for one pass through the eval loop.

```
iteration-1/
├── eval-top-months-chart/
│   ├── with_skill/
│   │   ├── outputs/
│   │   ├── timing.json
│   │   └── grading.json
│   └── without_skill/
│       ├── outputs/
│       ├── timing.json
│       └── grading.json
└── benchmark.json
```

Noor's chart is in `outputs/`, and her token count is in `timing.json`.